**Secrets kept out of child process environments**

On November 13, 2026, two kinds of secret were withheld from programs that Claude Code launches. The passphrase of the mTLS client key stopped reaching local git commands, ripgrep and the sandbox runtime's helpers. API keys and sign-in tokens stopped reaching the programs the sandbox runs for itself, such as its network bridge. Both arrived in Claude Code 2.1.325.